Access tokens from App Attest, the method that iOS and macOS apps use to call the Claude API from the device, have narrow limits. Each one is scoped to the developer's workspace, expires after 1 hour, and allows two operations only: sending messages and counting tokens. A token carries no end-user identity, since what gets identified is the app rather than the person using it. Any per-user logic therefore has to be handled in the app. The Claude for Foundation Models Swift package (beta, OS 27 betas required) requests new tokens as old ones expire.